Members of a Team or Enterprise organization remain responsible for installing and configuring the needed software themselves, including Claude Desktop on a Mac, Claude in Chrome, the 1Password desktop app and the 1Password browser extension. What an Owner's organization-level enablement changes is that eligible users begin seeing the ways to connect 1Password in Claude. This division of work applies to the 1Password for Claude beta.